Webhooks in Claude Security push new-finding events into your own systems, such as Slack or Jira. Create one under Claude Security settings to be notified whenever a new finding is added, meaning a newly reported vulnerability in a scanned repository. Claude Security is the continuous code scanning capability built into Claude, available in beta to users on Enterprise plans.